An animation studio's pipeline developer automates administrative chores for the studio's Claude Enterprise organization. He opens his calendar to note the date when the script's credential will lapse and can't find one.

There is no such date: in a Claude Enterprise organization, an Enterprise Admin API key doesn't expire. The organization's IP allowlist, a beta feature that accepts covered requests only from listed IP ranges, doesn't add a deadline either. It restricts where a key works, not for how long.

Whether the allowlist restricts his script at all depends on the key's scope. The Claude Enterprise allowlist covers the Admin API and the Compliance API with a key that covers only this organization. If his key is of that kind, the public address that the script's traffic leaves from has to be on the list, or its requests are denied.